Where does a developer choose the model, write the system prompt and list the tools in Claude Managed Agents (beta)? All three settings belong to the agent object, the persistent definition that sessions reference. In the Anthropic Java SDK they are supplied when calling `client.beta().agents().create()`, and a session then points to the result, for example with `.agent(agent.id())`. One exception exists: a session whose `agent` is given in the `agent_with_overrides` form changes those settings for that session only.